**Recreating a lost `data/` directory: two procedures**

"Create a lost Docker Compose data directory again" is the Claude Enterprise MCP tunnel repair for losing all of `data/`. It splits on whether a current backup exists. With one, put the directory back with the same owner and mode, update the server certificate because the restored copy can be expired, and create both containers again. Without a current backup, you rebuild `data/` instead.